Marisol maintains a plugin that her logistics company built for Claude, and she has just fixed a bug in it. Dispatchers use the plugin in chat and Cowork, while the engineering team uses it in Claude Code. She is looking for a "publish new version" button and can't find one.

On a Team or Enterprise plan, an organization releases an update to its own plugin by pushing to the plugin's Git repository. How the update then travels depends on the rollout route. With organization settings on claude.ai, members receive it after the marketplace, which is the repository listing the plugin, syncs from its default branch. With Claude Code managed settings, Claude Code updates the plugin when auto-update is on for that marketplace. Since Marisol's company uses both routes, she pushes once and then checks each route separately.